**The Connectors in new chats menu**

**Connectors in new chats** is a menu under **Settings > Capabilities** (claude.ai/settings/capabilities), available on claude.ai and in the Claude desktop app. It sets when Claude loads the tools of your connectors, meaning the actions Claude can take in linked outside services. The menu offers two options: **Only when a chat needs them** and **At the start of every chat**. Changing it is optional, and you can leave it on the default.